The maintainer of a Ruby quiz generator for teachers has written two helpers for his test suite. One compares Claude API objects field by field, and the other copies their fields out so that they can be saved as YAML.

The Anthropic Ruby SDK makes both redundant. Its parameter and response objects all inherit from `Anthropic::Internal::Type::BaseModel`, which uses structural equality: if two API calls return the same values, `==` on the responses returns true. The base class also supplies helpers such as `#to_h`, `#deep_to_h`, `#to_json` and `#to_yaml`, and it pretty-prints both instances and the classes themselves.

```ruby
a = Anthropic::MessageParam.new(role: "user", content: "Hello, Claude")
b = Anthropic::MessageParam.new(role: "user", content: "Hello, Claude")

puts(a == b) # true
puts(a.to_json)
puts(a.to_yaml)
```

He replaces the comparison helper with `==` and the export helper with `#to_yaml`.